Can a developer use their own organization as the test customer? For a Linked billing app on Claude Platform (beta), yes, until the app is live, provided the person linking is a test user with the Admin or Billing role there. The window is shorter when Anthropic has limited that organization to billing customers. In that case the link functions in **Testing** status alone, and after publishing, any request billed through it is met with `linked_billing_required`.